A construction firm imports job site names from a spreadsheet and applies them as labels to its Claude projects. Some cells have trailing spaces, one has a line break, and one contains a combined emoji. The developer wants a check that catches bad rows before any request is sent.

These labels are project tag values in the Claude Admin API (beta, header `ce-project-tags-2026-10-09`), and a value must meet these rules:

* Its length is 1–256 characters. Spaces and commas are allowed, so `Pier 4, North Yard` is valid.
* Whitespace can't be the first or last character.
* The prefix `anthropic:` is not allowed, whatever its case.
* Tabs, line breaks and other control characters are not allowed.
* Invisible characters are not allowed, such as zero-width spaces or the joiners inside combined emoji.

The importer can trim the ends of each cell and flag the remaining failures for manual correction.